Four gates appear in the plan for a shopping agent and seven in the plan for a merchant agent. The shared ones are fencing, provenance, caps and the prompt-stability test. The merchant role also carries guardrails, host approval and the approval surface, which can be a portal button, a console prompt or a review queue. Both lists come from the plan-back step of `/scaffold-commerce-agent` in Anthropic's commerce-builder plugin, found in the `anthropics/commerce-agents` repository.